**Does my question need its own message after the retrieved passages?**

*Beginner here. I send one user message with search results, then a second with the question. A customer's photo may be coming later. Is all that splitting required?*

No splitting is needed. In the Claude Messages API, top-level `search_result` blocks can share a user message with any other content block, and pairing them with a `text` question is the usual pattern:

```json
{
  "role": "user",
  "content": [
    {
      "type": "search_result",
      "source": "https://docs.company.com/warranty",
      "title": "Warranty Terms",
      "content": [{ "type": "text", "text": "Screens are covered for two years." }],
      "citations": { "enabled": true }
    },
    { "type": "text", "text": "Is a cracked screen covered?" }
  ]
}
```

Image or document blocks join the array the same way, beside the search result. Tool results forbid this mixing, and Managed Agents accepts search results only in tool results.